Whichever is shorter, the chat retention period or the retention period for all data, determines when a covered run is deleted on a Claude Enterprise plan. An organization whose all-data period is shorter than its chat period will see covered runs removed on the all-data schedule; otherwise the chat period governs. As Anthropic announced on December 8, 2026, this is how custom data retention treats most Claude Cowork scheduled task runs.